**What will I actually be able to do after finishing AI Fluency for Scientists?**

The Claude Academy course AI Fluency for Scientists (beta) sets three outcomes. First, you learn how to get AI help with analyzing sensitive data while keeping the data itself unshared. Second, you learn to request answers that you can verify, meaning the code, the assumptions and the sources are all shown to you. Third, you learn to hand an entire workflow over to the AI and then test whether the result deserves your trust. The course targets working life scientists, whether bench, computational or clinical.